**Every Claude model vanished after I edited `deniedModels`**

*I only meant to block Opus in Claude Desktop on third-party (3P). I wrote `"deniedModels": "opus"` and now nobody can use any Claude model. Help!*

The value has to be a list, and you gave it a plain string. Whenever `deniedModels` holds something other than a list, Claude Desktop treats every Claude model as turned off, and it stays that way until the value is corrected. Wrap the entry in square brackets:

```json
{
  "deniedModels": ["opus"]
}
```

With that value, only the Opus models are off and the others are available again.